"Broad first, specialized where needed" is one of three approaches to surface access in Claude Enterprise, a surface being a place where members use Claude. Under this approach every group is granted the general-purpose surfaces, while specialized surfaces go only to groups whose daily work calls for them. It fits when two conditions hold: the rollout objective gives no reason to hold a surface back, and only some groups need the specialized surfaces.